**Q: I'm building a review page from the playground plugin's document-critique template, and I want the right-hand side to match it. What belongs in that list of feedback items?**

The document-critique template, in Anthropic's claude-plugins-official repository, calls that area the suggestions panel. It has four filter tabs: All, Pending, Approved and Rejected. Its header shows a count for each status.

Each item in the list is a suggestion card with these parts:

- a line reference, such as "Line 3" or "Lines 17-24"
- the suggestion text
- the action buttons Approve, Reject and Comment, or Reset if the suggestion has already been decided
- an optional textarea for user comments